**Zoom REST API and Zoom GraphQL API compared**

The Zoom plugin's GraphQL reference, part of a partner-built plugin in Anthropic's knowledge-work-plugins repository, compares Zoom's two APIs. On its account, the REST API has 600+ endpoints, each returning fixed data; fetching several resources takes multiple requests, and over-fetching (receiving more data than needed) is common. The GraphQL API, which is in beta, has a single endpoint. Its client specifies the exact fields it wants, several resources arrive in a single request, and the reference describes over-fetching as eliminated.